Suppose your code runs a weather tool for a Claude API conversation and the fetch hits a network error. Claude needs to learn about it so that it can either explain the problem to the user or make another call. Report the failure as text in a `tool_result` block's `content`, and flag the block with `is_error`:

```json
{"role": "user", "content": [{"type": "tool_result", "tool_use_id": "toolu_01A09q90qw90lq917835lq9", "content": "ConnectionError: the weather service API is not available (HTTP 500)", "is_error": true}]}
```